"Prompt engineering techniques" is the third module in the Claude Academy course "Claude with Google Cloud's Vertex AI". It begins with a lesson called Prompt engineering and then presents four techniques, one lesson each: Being clear and direct, Being specific, Structure with XML tags, and Providing examples. The module finishes with a quiz on prompt engineering techniques.